**Will moving from the Start tier to Build or Scale let me submit larger batches to Claude's Message Batches API?**

The size of a single batch won't change. Start, Build, and Scale all allow at most 100,000 batch requests per batch, where a batch request is one part of a Message Batch. A higher usage tier raises the requests per minute (RPM) and the number of batch requests allowed in the processing queue at once:

| Tier | RPM | Batch requests in processing queue |
| --- | --- | --- |
| Start | 1,000 | 200,000 |
| Build | 2,000 | 300,000 |
| Scale | 4,000 | 500,000 |

So the queue fits two maximum-size batches on Start, three on Build, and five on Scale. These limits are shared across all models.